**Where a converted Word file appears among project attachments**

When claude.ai converts a document such as a Word file to text as it is added to a project, the Compliance API lists it as a plain-text document rather than as a file upload. Claude Enterprise reviewers see `mime_type` set to `text/plain` and an ID with the `claude_proj_doc_` prefix, and they read the content through Get project document content. Every plain-text project document, converted or not, has the attachment `type` value `project_doc`.